**`kubectl get pods` for sandbox pods and their nodes**

```bash
kubectl -n cma get pods -l anthropic.com/role=sandbox -o wide
```

This listing shows the sandbox pods of self-hosted Claude Managed Agents together with their nodes. It appears twice in the procedure for stopping a `Terminating` pod. The first run shows which pods are `Terminating`. The second run comes after you end a pod's processes and checks that the pod no longer has that status. A new pod can carry the same name as the old one.